Group-based Claude Code settings on Enterprise plans resolve overlapping membership by rank. The organization ranks its groups, and each member gets the whole configuration of their highest-ranked group. Configurations don't merge, so a member who belongs to two groups receives the server-managed settings of the higher-ranked one and nothing from the lower-ranked one.